Two volunteers share the code for a birdwatching log that will use Claude Managed Agents to tidy up sighting reports. One of them has a key exported in her shell, and the other signed in through Anthropic's command-line tool and has no key at hand. They are about to write a small loader that checks each place in turn.

The Anthropic Go SDK does this lookup itself when the client is built with no arguments:

```go
client := anthropic.NewClient()
ctx := context.Background()
```

Called this way, `anthropic.NewClient()` resolves credentials from the environment: the `ANTHROPIC_API_KEY` variable, or the `ANTHROPIC_AUTH_TOKEN` variable, or a profile created with `ant auth login`. The same line therefore works on both laptops. For local development this default form is the preferred one, and the key should not be hardcoded.